**The Google Drive navigation Skill's research workflow**

The sample Google Drive navigation Skill in Anthropic's March 5, 2026 guide "Skills explained" is written for an example company, Meridian Tech, as part of a competitive-analysis research agent. A Skill is a folder of instructions and resources that Claude loads when relevant. This one ends with a five-step procedure for Claude to follow:

```
## Research Agent Workflow

1. Identify topic category (product, market, customer)
2. Search relevant folder with targeted keywords
3. Retrieve 3-5 most recent/relevant documents
4. Cross-reference with `/Strategy & Planning/` for context
5. Cite sources with file names and dates
```